Hiro's brand book for a hotel group runs to ninety pages, mixing company history and photography moods with the rules that matter for daily work. He wants Claude to go for the rules and not spend its attention deciding whether the founder's story counts as brand.

When he asks Claude Cowork to build a brand skill, a reusable command such as /on-brand, he should list what the skill covers. The wording "The skill should enforce our color tokens, typography, spacing, and voice rules" names four parts. Naming them means that Claude reads those sections of his documents first instead of guessing what counts as brand. Hiro keeps the brand book in the working folder, selects the folder in the chat bar, and includes that list in the prompt.